**Override or update? Choosing where to make a change**

A multiagent setup in Claude Managed Agents (beta) can be altered in two ways: by sending agent configuration overrides when a session is created, or by updating the saved lead agent, the one that the session runs. The right route depends on whose configuration must change.

*Goal: give the lead different MCP servers for one session.* Use an override. It can replace the MCP servers of the lead and of its `self` copies, the copies allowed by a `{"type": "self"}` list entry. Agents referenced by ID are unaffected by it.

*Goal: have the lead use a subagent's newer definition.* Update the lead. Its configuration was snapshotted at its last create or update, and referenced agents stay at the versions resolved earlier. Saving a new definition of the subagent changes nothing for the lead until its `subagents.predefined_agents` list references the newer version.

*Goal: change the inference geography.* Plan for the whole team. The pin lives in `inference_geo` inside the `model` of each agent definition, and the requirement is all or nothing: the lead and every agent in `subagents.predefined_agents` and `workflows.predefined_agents` pin the same geography, or none pins one. Saving the lead triggers the check, and a session-create override that changes any pin triggers it again.

Consider a lead and two listed agents, none with a pin. An override that pins the lead alone produces a mismatch, and the request gets a 400 validation error. To pin the team, set the same `inference_geo` on both listed agents, then update the lead with that pin and with lists that reference the new versions.